**Q: What does `validate_asm.py` actually look at?**

The script is the validator of the instrument-data-to-allotrope skill, part of the bio-research plugin in Anthropic's anthropics/knowledge-work-plugins repository, and it inspects Allotrope Simple Model (ASM) output. It checks six things:

- Correct technique selection, such as multi-analyte profiling versus plate reader
- Field naming conventions, which are space-separated, not hyphenated
- Traceability of calculated data through `data-source-aggregate-document`
- Unique identifiers for measurements and for calculated values
- Presence of required metadata
- Valid units and sample roles

For units and sample roles, unknown values get soft validation: they raise warnings rather than errors unless `--strict` mode is used.